**Contents of the Apify plugin for Claude**

The Apify plugin in the Claude marketplace includes five skills and one agent. The skills are `apify-actor-development`, `apify-actorization`, `apify-generate-output-schema`, `apify-sdk-integration` and `apify-ultimate-scraper`. The agent is named `apify`. The first three skills concern Actors, which are Apify's serverless cloud programs for web scraping, automation and data processing.